A founder connects her startup's Claude organization to a pitch-deck editor so that the editor's Claude usage lands on her account. She sees plenty of credit, but the editor's developer sees her requests refused.

The editor relies on Linked billing, a Claude Platform OAuth feature in beta that bills Claude API requests to the customer's organization, and only some kinds of credit work for it. Certain promotional credits from Anthropic can't cover such requests, among them the monthly API credits bundled with Claude Max, Ultra, and Team plans. Credits granted through Anthropic's partner, VC, and startup programs are ineligible too. The developer should ask where the founder's balance came from. If it's all startup-program credit, she can buy credit for her organization in the Claude Console, which can pay for these requests. An organization on invoiced billing is simply invoiced for them.